**My browser history is a mess. I remember Claude docs on cost, model naming and end-of-life dates all having similar URLs. What was the pattern?**

All three sit under `/docs/en/about-claude/` on platform.claude.com, and each answers a different question:

- Pricing covers cost, including batch discounts and prompt caching rates: https://platform.claude.com/docs/en/about-claude/pricing
- "Model IDs and versioning" covers how model IDs, aliases, and pinned snapshots work: https://platform.claude.com/docs/en/about-claude/models/model-ids-and-versions
- "Model deprecations" covers lifecycle status and retirement commitments for every Claude model: https://platform.claude.com/docs/en/about-claude/model-deprecations

Watch the second address when typing from memory. It has an extra `models/` segment after `about-claude/`, while the Pricing and "Model deprecations" pages sit directly under that path.